Triaging a CI test failure involves recognizing the problem, running ordered checks, matching paired observations to likely meanings, consulting earlier lessons, and deciding whether to page someone. A heading covers each of those five needs: Symptoms, First checks, Correlation table, Known causes and Escalation. That five-part layout organizes `test-failures.md`, the fictional worked-example triage reference in Anthropic's On-Call Kit (anthropics/oncall-kit).